`manage-poptin-email-campaigns` is a skill in the Email Campaigns & Newsletters - Poptin plugin from the Claude marketplace. It creates, edits and designs Poptin email campaigns and reviews launch readiness. Two of its sending actions carry conditions: the tests it sends are approved tests, and it sends or schedules campaigns with confirmation. For campaigns that already exist, the skill can pause, resume or delete them.